Two requests reach Ravi, who maintains scheduling software for a university lab. The lab head wants to see every date of the weekly group meeting, and a student booked an equipment session on the wrong Zoom calendar and wants it shifted to the right one.

The Zoom Calendar API has a dedicated operation for each, both built on the path of a single event. The Calendar reference in the Zoom plugin for Claude, from the anthropics/knowledge-work-plugins repository, lists them:

```
GET  /calendars/{calId}/events/{eventId}/instances    Instanceevent
POST /calendars/{calId}/events/{eventId}/move         Moveevent
```

The weekly meeting is a recurring event, and its individual occurrences are called instances. `Instanceevent` lists all instances of the specified recurring event, which answers the lab head. For the student, Ravi calls `Moveevent`, which moves the specified event from one calendar to another specified calendar.